# Troubleshooting: "Claude Tag has been turned off for your Claude organization"

**Symptom.** Claude Tag lets people mention or DM Claude in a Slack workspace that is paired with a Claude organization on a Team or Enterprise plan. Instead of doing the task, Claude answers:

> Claude Tag has been turned off for your Claude organization (the one this Slack workspace is connected to). A Claude admin for that organization can turn it back on in Claude admin settings.

Channel mentions, DMs, and `@Claude connect` all produce this reply. In a DM the parenthetical changes and names the organization that the sender's connected claude.ai account belongs to.

**Cause.** Either the **Enable Claude Tag in Slack** switch is off in admin settings, or the organization isn't enabled for Claude Tag. Read the parenthetical first, because the relevant switch is the one in the organization it points to.

**Fix.**

1. An Owner opens `claude.ai/admin-settings/claude-tag` and turns on **Enable Claude Tag in Slack**. If the switch was the cause, the next mention gets a normal reply. When the switch can't be turned on, go straight to step 2.
2. If the message continues, find out which Claude organization the workspace is paired to. A company with a trial organization beside its main one may have paired the wrong one. An Owner in that wrong organization can revoke the pairing, which frees the workspace to be paired to the right one.
3. If the right organization has the switch on and the reply still appears, ask your account team to confirm that Claude Tag is enabled for it.

**Warning for step 2.** Revoking the pairing permanently deletes the workspace's Claude data, including memory, channel configurations, sessions, and the routines set up in its channels.